**Continue versus resume in the Claude Agent SDK**

Continue and resume are two Claude Agent SDK options that both pick up an existing session, the conversation history saved from an earlier run, and add to it. They differ in how the session is found. Continue locates the most recent session in the current directory, so there is nothing for you to track, and it works well when an app runs one conversation at a time. Resume takes a specific session ID, and tracking that ID is your job.